**How a prompt travels from an MCP server to Claude and back**

Once a Model Context Protocol (MCP) server has finished its own work, for instance fetching Wikipedia articles, it may still need generated text for its response. It writes a prompt asking for that text and sends the prompt in a request to the MCP client. Claude is then called by the client with that prompt, the output comes back from the client to the server, and the server puts it to use in its response. This round trip is the MCP sampling flow, and the server's request is called a sampling request.